A ramp limit 429 from the Claude API means that an organization's token usage on a model grew too sharply. Recovery begins with waiting at least as many seconds as the `retry-after` header gives before retrying. Next, hold traffic at a level where requests succeed, and raise it by no more than one step per minute, the step being the allowed increment above the recent peak. Scheduled and bulk jobs should begin at a low rate with requests spread evenly, not sent all at once.